Someone who asks the Claude app for a document or slide deck and doesn't receive a file should check whether the prompt named a format, such as PowerPoint or PDF. With no format stated, Claude may skip creating a file and deliver the work in another form, one that is revised within Claude and exported when the work is done. That form is called an artifact. This outcome is a possibility for prompts without a format, not a certainty.